About half a US cent per support ticket, the drop from roughly 3.43 to 2.93 cents, came off Claude Opus 5's cost through changes to the system prompt alone. Before the change, prompts inherited from Claude Opus 4.8 had been costing 36% more per ticket on the newer model than on the older one, with accuracy unchanged. Anthropic reported the saving as 14% in a 44-ticket evaluation from August 2026. The step that produced it is a prompt audit, a check of the prompt against the model now in use.